A user who holds the admin role in a Claude Platform organization can authenticate administrative calls with a token in place of a key. The request places that token in the `authorization: Bearer` header. For the Admin API to accept it, the access token needs one particular scope, `org:admin`. Users who lack the admin role are unable to get a token with this scope.